**Adding a proxy while keeping the SDK's defaults**

A coworking space routes outbound traffic through a proxy, including calls from its room-booking assistant to Claude. The developer built a bare `httpx2.Client` for this and is now trying to copy the library's timeout and connection-limit settings into it by hand.

The Anthropic Python SDK makes the copying unnecessary. `DefaultHttpxClient`, and `DefaultAsyncHttpxClient` for async code, accept customizations such as proxies and transports while preserving the SDK's default configuration, including timeouts and connection limits. They are the classes to use in place of raw `httpx2.Client` and `httpx2.AsyncClient`.

Pass one as `http_client` in the constructor:

```python
from anthropic import Anthropic, DefaultHttpxClient

client = Anthropic(
    http_client=DefaultHttpxClient(
        proxy="http://my.test.proxy.example.com",
    ),
)
```

To customize per request, use `client.with_options(http_client=DefaultHttpxClient(...))`. If both `proxy` and `transport` are given to `DefaultHttpxClient`, requests use the proxy and skip the transport.